An event planner asks Claude to reorganize her seating spreadsheet and dislikes the result immediately. She wants that one change reversed and nothing else.

Timing matters in Claude Sheets, the spreadsheet built into Claude that is in beta on Pro, Max, Ultra, Team, and Enterprise plans. When Claude finishes, a card says what it updated. If the card shows "Undo," selecting it takes back only that change. The card is short-lived: it goes away a few seconds after she is back in the sheet, or as soon as she works in the cells.

Once the card is gone, she uses Version history to restore an earlier version. That route is broader, because restoring also removes edits made after that version. If she added ten guests after Claude's change, restoring the earlier version would remove those entries too.